**Q: I run the same Linux Zoom Meeting SDK bot in production, in batch jobs and locally. Does the Zoom plugin's guide give env-var presets for each?**

It gives three. The Linux Meeting SDK bot guide in the partner-built Zoom plugin (`anthropics/knowledge-work-plugins`) sets the bot's join and reconnect retries through four environment variables. High-priority production uses aggressive retries, cost-sensitive batch processing is conservative, and development or testing fails fast. The interval and delay values are in milliseconds.

```bash
# High-priority production bot (aggressive retries)
export BOT_JOIN_RETRY_ATTEMPTS=10
export BOT_JOIN_RETRY_INTERVAL_MS=30000  # 30s
export BOT_RECONNECT_MAX_ATTEMPTS=5
export BOT_RECONNECT_BASE_DELAY_MS=1000  # 1s

# Cost-sensitive batch processing (conservative)
export BOT_JOIN_RETRY_ATTEMPTS=3
export BOT_JOIN_RETRY_INTERVAL_MS=120000  # 2min
export BOT_RECONNECT_MAX_ATTEMPTS=2
export BOT_RECONNECT_BASE_DELAY_MS=5000   # 5s

# Development/testing (fail fast)
export BOT_JOIN_RETRY_ATTEMPTS=2
export BOT_JOIN_RETRY_INTERVAL_MS=10000   # 10s
export BOT_RECONNECT_MAX_ATTEMPTS=1
export BOT_RECONNECT_BASE_DELAY_MS=1000   # 1s
```